**claude-mythos-5 and claude-fable-5 in Anthropic.Bedrock**

The models `claude-mythos-5` and `claude-fable-5` gained support in the Anthropic C# SDK's Anthropic.Bedrock package with version 0.9.0, released on 2026-06-09. The same API feature included support for server-side fallbacks on refusal. For API providers without server-side fallbacks, that release separately added a client-side fallbacks middleware.